Did it go through? A developer at a sports league clicked accept on Anthropic's terms a few minutes ago and wants proof before she tells the team behind their match-recap writer to proceed.

On Claude Platform, the signal is in the Claude Console. After a company accepts the terms for Enterprise Frontier Safeguards (EFS, in beta), it has access once the **Programs** page at platform.claude.com/settings/programs shows **Configure**. Seeing **Enterprise Frontier Safeguards** listed on that page means only that the company is eligible.

With **Configure** showing, a company that uses EFS goes on to add cloud resources, since EFS isn't on until a workspace is set up too. If **Configure** doesn't appear, she should check the cases listed at the end of the Accept the terms part of the EFS setup guide.